**Your install isn't called `mcp-tunnel`**

A command such as `kubectl -n mcp-tunnel patch secret tunnel-tls --patch-file /dev/stdin` needs editing if your Claude Enterprise MCP tunnel install goes by a different name. Put that name wherever `mcp-tunnel` appears, in every step and command for the install, linked pages included. The reason is that server certificate renewal steps are written for defaults: `values.yaml` and `mcp-tunnel` on Helm, and the install's deployment directory as the working location on Docker Compose. A step that states something different overrides them.